**Model-invoked and user-invoked skills**

Agent Skills in the Claude Agent SDK can be triggered in two ways. A model-invoked skill is one that Claude decides on its own to use, judging from the context. A user-invoked skill is one that you dispatch directly by sending `/<name>` in a prompt, where `<name>` is the skill's name. Both routes apply to skills defined as `SKILL.md` files.